Staged software demos have left a sales vice president skeptical. Each one shows a single tidy task, and she wants to see how a tool holds up across an ordinary, crowded morning.

One segment of the Virtual Claude Workshop, which Anthropic presents with Tenex, addresses that doubt. Called "Day in the Life," it is shown live and follows a business leader through one continuous morning with Claude. The workshop describes it as "a real workday, not a demo sandbox." Four scenarios make up the morning. A brief is pulled from Slack and Salesforce. A variance analysis is produced for a CFO who needed it by noon. A board deck comes together, in the workshop's words "the board deck that built itself." Last is an internal tool that Engineering had said it could not get to this quarter.